**I assumed a `schema_enforcement_failed` stop was infrastructure noise, so my Claude eval logs it with the timeouts. Wrong?**

Yes, when your application doesn't recover from the stop. In that case handle it the way a refusal is handled: as a graded outcome, not an error, recorded under its own metric. The `errors.jsonl` sidecar holds harness/serving errors, timeouts and served-model mismatches, and an unrecovered `schema_enforcement_failed` stop is tracked apart from those. Its own metric also keeps it from being summed with zeros caused by lack of capability.

One more rule applies to grading. Whatever partial output came back before the stop must never be marked as a pass, even if the fragment looks right.